**Turned the effort up, still no reasoning after the file read**

A coding agent on `claude-opus-5-6` thinks at length about the user's request, calls a file-reading tool, and then responds to the file contents with no `thinking` block. This pattern is normal for thinking with tool use in the Claude API. The first request after user input typically holds most of the reasoning, and a request that merely handles tool results may have none. No effort level removes that possibility, including `xhigh` and `max`.